**Keeping context small on long jobs**

*Experienced Claude Agent SDK user here. My runs go on for dozens of turns and get expensive. How should I structure them so the main agent's context doesn't bloat?*

Hand isolated pieces of work to subagents. For long or expensive tasks in the Claude Agent SDK, offloading that work keeps the main agent's context lean. The qualifier matters: this advice is about isolated work, meaning parts of the job that stand apart from the rest.

If you want to follow what the subagents are doing, both the Python and TypeScript SDKs support the `SubagentStart` and `SubagentStop` hooks, callbacks that fire when a subagent spawns or completes. They are commonly used to track and aggregate parallel task results, and since hooks run in your application process, they consume no context.